**What does a stakeholder-summary output look like, top to bottom?**

Beneath the work-product header, the template of the stakeholder-summary skill (in the commercial-legal plugin of Anthropic's claude-for-legal repository) starts with a title line naming the counterparty and the type of agreement, followed by one of three verdicts:

```markdown
**[Counterparty] [Agreement type]** — [READY TO SIGN | NEEDS CHANGES | BLOCKED]
```

Next comes a paragraph on what the agreement does in business terms, such as "this is the contract for the dashboard tool the marketing team wants." A second paragraph gives the catch, if there is one: whatever would surprise the stakeholder later if nobody mentioned it now. A "What you need to do" checklist follows, and an "Approval" line closes it with who is approving and the expected timing.